A plugin made of many skills could end up producing pages that look like many unrelated products. Anthropic's small-business plugin avoids this by giving all of its skills one visual system, which they must consult before they build an HTML page and which rules out per-skill color palettes. That system is called "the house look," and it lives in `small-business/shared/artifact-style.md` in the anthropics/knowledge-work-plugins repository on GitHub.